**Inherited script, wrong key?**

*I took over a reporting job that targets the Claude Enterprise Analytics API. The only secret in our vault starts with `sk-ant-admin01-`. Is that the right one to plug in?*

That prefix marks a Console Admin API key, and this key type cannot call the Claude Enterprise Analytics API. It is the credential for the Claude Code Analytics API, a separate API. Your job needs an Analytics API key. That name refers to an Enterprise Admin API key that was created in claude.ai, not in the Claude Console, and that carries the `read:analytics` scope. Ask your Claude Enterprise organization's primary owner to create one, since only the primary owner can.